**Which thread actually did the work?**

*Multiagent session on Claude Managed Agents. I opted in to text previews and got none, so I suspect I'm watching the wrong thread. How do I check?*

List the session's threads with `GET /v1/sessions/{session_id}/threads` to find which one ran. Event deltas (the beta live text previews) cover only the thread a connection is reading, so a turn that never touched your thread produces no `event_start` or `event_delta` there. With the Python SDK:

```python
for thread in client.beta.sessions.threads.list(session.id):
    print(thread.id, thread.parent_thread_id)
```

The primary thread has a null `parent_thread_id`, and child threads have a non-null one. To preview a child thread, open `GET /v1/sessions/{session_id}/threads/{thread_id}/stream` with the `event_deltas[]` parameter.